Three things are worth tracking together when working with the Zoom Meeting SDK in Unreal Engine: the Unreal Engine version, the version of the Unreal wrapper for the SDK, and the Meeting SDK behavior. Recording them against one another produces a version matrix. Keeping such a matrix is a compatibility practice recommended by `versioning-and-compatibility.md`, the Unreal versioning reference in the partner-built Zoom plugin for Claude on GitHub.